`runner-scaffold.mjs` is meant for projects with no eval runner to adapt. If a Claude app already has one, the Claude API skill's `/claude-api build-eval` workflow keeps it. There is one condition: before the hillclimb loop of variant rounds starts, the existing runner is checked for the scaffold's properties. Those include rep-aware filenames with resume, jittered backoff, a per-case wall-clock ceiling, a served-model assertion, a harness-integrity gate and a failure sidecar.